**We've used Claude on Amazon Bedrock since 2025 but only adopted Claude Sonnet 5.5 recently. Which date counts for the thinking-block 400?**

The date of your AWS account's first use of any Claude model on Bedrock counts, not the day you adopted Claude Sonnet 5.5. For the "Possible 400 error" models (Claude Fable 5.1, Claude Opus 5.5, Claude Sonnet 5.5, Claude Haiku 5.5), the 400 error for a failed prefix check applies to accounts that first used Claude on Bedrock on or after August 31, 2026. That check fails when `system`, `tools`, or earlier messages changed after a thinking block was produced. Your account predates the cutoff, so with the beta setting `prefix_mismatch_behavior` unset it can get either the 400 error or no error. Handle both.